# Annotated Listing: Each Argument of a Claude Cache Pre-Warm in Python

A pre-warm is a Claude API request that writes the prompt cache before real users arrive. In this Python SDK call, `client` is the API client and `SYSTEM_PROMPT` holds the same system text that production requests send.

```python
client.messages.create(
    model="claude-opus-5-6",
    max_tokens=0,
    thinking={"type": "adaptive"},
    output_config={"effort": "high"},
    system=[{
        "type": "text",
        "text": SYSTEM_PROMPT,
        "cache_control": {"type": "ephemeral"},
    }],
    messages=[{"role": "user", "content": "warmup"}],
)
```

**`model`.** Caches are scoped to a model, so this must be the model that serves real traffic.

**`max_tokens=0`.** This value makes the call a pre-warm: prefill runs and nothing is generated. It is an `invalid_request_error` when combined with `stream: true`, `thinking.type: "enabled"`, `output_config.format`, a `tool_choice` of `{"type":"tool"}` or `{"type":"any"}`, or a Message Batches request.

**`thinking` and `output_config`.** Adaptive thinking and `"high"` effort are example values. Swap in whatever production uses, because both settings are rendered into the prompt and a mismatch can write an entry that real requests never hit.

**`system`.** The `cache_control` marker, called a breakpoint, sits on the last block that the pre-warm shares with the real request. That block is the system prompt here; in another application it could be the tool definitions. An explicit marker is needed because top-level automatic caching would key the entry to the placeholder message.

**`messages`.** The word `"warmup"` is only a placeholder, and any non-whitespace string can replace it. The API reads it during prefill and never answers it. It must not carry the `cache_control` marker.

**What comes back.** The response has `content: []`, a `stop_reason` of `"max_tokens"` and a populated `usage` block. Empty content is the expected result of this call, so code that handles the response should not treat it as a failure.